Two fingerprints are written next to the departing cluster's name in a toy maker's notes, and the engineer is tempted to have both revoked. The cluster is one install of the company's Claude Enterprise MCP tunnel, which lets designers ask Claude about parts catalogs.

Revocation works by elimination. Start with the departing install's certificate authority (CA) fingerprints. Cross out each one that was also recorded for a remaining install or for an added host, meaning a Docker Compose host that uses its first host's certificate and CA. Then cross out any new CA that one of those still has to move to. Only what is left gets revoked.

Hand those fingerprints to an Owner (Owner or Primary Owner), who matches and revokes them under **Certificates**. A wrong choice hurts at once: requests fail on any install still using a revoked CA until an Owner adds it again or you replace it.